**Getting auto mode's server-side check with experimental betas disabled**

Teams that run Claude Code behind an LLM gateway with `CLAUDE_CODE_DISABLE_EXPERIMENTAL_BETAS` set can still have the server check calls in auto mode. The release of November 6, 2026, version 2.1.319, made that combination work through one more environment variable, `CLAUDE_CODE_AUTO_MODE_SERVER`, given the value `1`. Where the variable is set matters: an organization that sets `CLAUDE_CODE_DISABLE_EXPERIMENTAL_BETAS` in managed settings has to put `CLAUDE_CODE_AUTO_MODE_SERVER=1` in managed settings as well.